# Side by side: what was sent and what the transcript returns

For Claude Enterprise organizations, the Compliance API rebuilds a local session transcript from the Claude API calls captured while a client such as Claude Code ran on a user's machine. The table pairs each kind of content in those calls with its counterpart in `GET /v1/compliance/apps/sessions/local/{session_id}/messages`.

| In the session | In the transcript |
| --- | --- |
| Prompts, assistant text, tool calls, text of tool results | Returned as sent, apart from size truncation |
| Thinking blocks | Absent |
| Tool definitions, MCP server configuration | Absent |
| System prompt | Marker message `[system prompt content not shown]` |
| Image, PDF, other binary or structured block | `text` block such as `[image content not shown]`, `truncated: true` |
| Non-text items in a tool result | One `[N non-text item(s) not shown]` entry, `truncated: true` on the result block |
| Web search | Query kept in `input`; results omitted |
| Citations on an answer | Text kept, citation metadata dropped, `truncated: true` |
| Code execution tool | Code kept in `input`; non-text output replaced by a placeholder |
| Connector text kept in a file | A file reference in `input`; a saved result shows the path and a short preview |

Three details qualify these rows. The system prompt marker normally shows up once per session, and a session with no available content has none at all. The general pattern for the image row is `[<block type> content not shown]`, with the block's type filled in.

The first row carries a warning. None of the omissions amount to redaction: a credential, URL, or piece of personal data inside returned text stays unmasked, so every transcript should be treated as sensitive.